Active scientists at academic or nonprofit research institutions worldwide can get Claude Science at a discount, with their group's principal investigator serving as the route for verifying eligibility. The offer is Anthropic's discounted Claude Team plan for scientists. Industry R&D teams, contract research organizations and for-profit companies are pointed elsewhere, to the Team and Enterprise plans.